**Q: I always assumed a Cowork task is tied to the device I started it on. Is that still how it works?**

That isn't true of Claude Cowork in the cloud. There, Claude's work runs on Anthropic's servers, and sessions follow your Claude account, so you can switch surfaces in the middle of a task, moving between desktop, web and mobile.

On Pro, Max and Ultra plans, new Cowork tasks moved to the cloud on October 6, 2026. Tasks you started on your computer before that date are the exception: they stay there and show a banner saying they run only on this computer. Capabilities that reach your machine, such as local file access, browser use and computer use, still need the Claude Desktop app open.